On Monday mornings, an operations manager at a logistics company wants to see which integrations staff have asked to have added to Claude, with the freshest asks at the top.

The List Connector Requests endpoint, part of the Claude platform's beta Connector Requests API, gives him that view. A Connector Request records that members of an organization have asked for a directory connector. The call is:

```
GET /v1/organizations/connector_requests
```

It lists the organization's Connector Requests with the most recently requested first, so whatever was asked for over the weekend appears ahead of older items and he has no need to re-sort by date. The path carries no connector identifier, because it covers the organization's requests as a whole. Endpoints that act on one request add `{directory_connector_id}` to this path.